admin.claude.com is where a new Enterprise Admin API key has to be created if its Compliance API scopes are to reach all linked organizations, meaning the Claude Enterprise organizations held by the same parent organization. A new key created anywhere else doesn't get that full reach for scopes like `read:compliance_org_data`. Compliance API scopes also work only while the Compliance API is on.